Anthropic support is the second of two remedies when **Refresh** on a linked cloud account in the Verification Portal says that the Claude Platform organization “is already managed under another Verification Portal profile”. The first remedy is signing in as an admin of that organization. Support is reached through https://support.claude.com/en/articles/9015913-how-to-get-support. Give them your organization's name, the ID of the AWS account, Google Cloud project, or Azure subscription, and the exact message.